While reviewing a data pipeline change, analyst Sofía leaves a remark on a line and later decides it was mistaken. She reopens it, erases the text and saves. She wants to know whether a blank entry will now appear in her feedback.

It will not, if the page follows the playground skill's diff review template from the playground plugin in anthropics/claude-plugins-official on GitHub. The template's `saveComment(lineId)` function trims the textarea value. Non-empty text is stored in `comments`, the object mapping line identifiers to comment text, and empty text deletes the entry:

```javascript
function saveComment(lineId) {
  const textarea = document.getElementById(`textarea-${lineId}`);
  const comment = textarea.value.trim();

  if (comment) {
    comments[lineId] = comment;
  } else {
    delete comments[lineId];
  }

  renderDiff(); // Re-render to show comment indicator
  updatePromptOutput();
}
```

Either way, the function then calls `renderDiff()` to re-render and show the comment indicator, followed by `updatePromptOutput()` to refresh the prompt. Since trimming comes first, a box holding only spaces counts as empty too.